The `user` and `assistant` message structure of the Claude API is where tool use lives. Tools are integrated directly into those two kinds of message. This sets the Claude API apart from APIs that keep tool use separate or that introduce special roles such as `tool` or `function`. Claude's call to a tool is a `tool_use` block in an `assistant` message, and the answer is a `tool_result` block in a `user` message.